A civil engineer's design doc for a drainage upgrade has passed its test with a fresh Claude reader. She is tempted to send it to her team right away without opening it again.

The Final Review in Anthropic's doc-coauthoring skill (anthropics/skills GitHub repository) asks for three things first. It begins when Reader Testing, the check with a context-free Claude instance, passes. The skill has Claude recommend that the user do a final read-through themselves, because they own the document and are responsible for its quality. Claude also suggests double-checking any facts, links or technical details. Finally, it asks the user to verify that the document achieves the impact they wanted. For the engineer, that means rereading the text, confirming her figures and links, and judging the result against her aim. Claude then asks whether she wants one more review or considers the work done.